**An Overview of the PlanetScale Connector for Claude**

PlanetScale appears in the Claude marketplace as a connector, at claude.com/marketplace/plugins/planetscale-connector. Its listing describes it as "Authenticated access to your Postgres and MySQL DB's", and the page has an "Add to Claude" link for adding it.

Five kinds of PlanetScale material fall within the connector's reach: a user's organizations, databases, branches, schema, and Insights data. The tools for listing and retrieving resources follow that same layout.

Three tools list resources:

- `planetscale_list_organizations`
- `planetscale_list_databases`
- `planetscale_list_branches`

Three matching tools retrieve a single resource of each kind:

- `planetscale_get_organization`
- `planetscale_get_database`
- `planetscale_get_branch`

A seventh tool, `planetscale_get_branch_schema`, retrieves the schema of a branch. Unlike organizations, databases and branches, schema has only a get tool in the listing, and that tool's name ties it to a branch.

The fifth kind of material, Insights data, has its own retrieval tool, `planetscale_get_insights`. The connector also carries `planetscale_search_documentation`, which searches documentation.

Every tool name begins with the prefix `planetscale_`, followed by a verb and the thing that the tool acts on. The tools above use three verbs: list, get and search.